**Did citations get removed in Claude API version 2026-10-21?**

A coworker says we have to strip citations out of all our Messages requests now. Is that true? We rely on them heavily.

**Answer:** Only one placement became an error. If a `user` message contains a `text` block whose `citations` array is non-empty, `2026-10-21` returns a 400 error. That includes `text` blocks inside a `search_result` block in a `user` message. Delete `citations` from those blocks.

Two uses continue to be accepted. You can leave citations on `text` blocks in `assistant` messages, for example when you replay Claude's earlier answers as history. You can also keep this setting on documents and search results:

```json
"citations": {"enabled": true}
```